**Why a denied file or domain can still be reached**

A script can open `.env` even though a `Read` deny rule names that file, and `curl` can reach a domain that a `WebFetch` deny rule blocks, as long as the sandbox is off. Both gaps have one cause: Claude Code compares permission rules with the tool call being made, not with what the call is meant to achieve. Coverage does stretch a little past the named tool, since some Bash commands like `cat .env` are caught by the `Read` rule. Turning on the sandbox closes the `curl` case.